**Q: We pin each MCP client to one server instance with cookies. What happens if that instance crashes while a tool is waiting for the user's answer?**

All state is lost, and the tool call has to start over from scratch. MCP proposal SEP-2322 (created 2026-02-03) warns that stateful load balancing is not fault tolerant for this reason. The impact depends on the kind of tool. An ephemeral tool accumulates no server-side state, so a restart doesn't necessarily matter. A persistent tool, such as one that accesses an agent or spins up a VM, does accumulate state on the server, and for it the loss is an issue. SEP-2322 has Final status and is preserved as a historical record; the current MCP specification holds the authoritative requirements.